# Worked example: giving Code to one group in Claude Desktop on 3P

An administrator deploys Claude Desktop on third-party (3P) to an engineering team and a sales team. The engineers want Claude Code with a graphical interface, and the sales team has no use for it.

**Which feature fits?** Code does. It is the embedded Claude Code interface, built on the same engine as the standalone CLI, and it adds a graphical session manager.

**What turns it on for engineers?** No step is needed, because Code is on by default. The work is on the other side: the administrator turns off Code in the configuration that goes to the sales team's devices.

**Does Code need a second profile?** It doesn't. Code inherits the Claude Desktop on 3P configuration. Each time the app starts a Code session, it converts its configuration keys to the matching Claude Code settings and passes them along, so a single profile governs both the Claude tab and the Code tab.

**Will the policy keys, such as the sandbox limits, take effect?** The administrator checks whether the engineers' sessions have any direct Claude Code configuration. They have no `managed-settings.json` file, no OS configuration profile for Claude Code, no Windows registry policy for it, and no server-managed settings. With none of the four present, Claude Desktop's policy applies automatically, and `parentSettingsBehavior`, the key that merges Claude Desktop's policy with Claude Code's own managed settings, can stay unset. The limits on shell commands still depend on where the sandbox runs.